**Deleting `tool_reference` blocks from my async call's progress update feels wrong, since Claude may need them. Any way to deliver them?**

Yes: turn that one call into an ordinary call. The Claude Messages API rejects these blocks in a progress update or in a late result that ends a call, but it accepts them in a call's one final result.

End the call first. In `messages`, replace its first result with one final result that has only the `tool_reference` blocks, remove its late results, and drop any `user` message left empty. Other calls can stay async, and the wait tool stays in `tools`.

The edit invalidates the prompt cache from the first edited message on, and it can fail the prefix check if responses have thinking blocks. On a message thread, replay the conversation in a new create request.